**Q: If I skip the subscription and use Claude through the API, there's no flat monthly fee and I just pay for what I consume. Is that right?**

Yes, that is how the Claude Code ROI guide in the anthropics/claude-code-monitoring-guide repository describes it. In its cost comparison, API usage is pay-per-token, and the monthly cost is listed as "Variable by model", so the bill depends on how many tokens you use and which model you choose. The guide names custom integrations and batch processing as the best fit for API usage. This contrasts with the Claude Pro and Claude Max subscriptions in the same comparison, which carry fixed monthly prices.